**I develop on a Mac and deploy to Linux. Are both OK for memory stores with a self-hosted Claude Managed Agents worker?**

Yes, both qualify. Memory stores on self-hosted environments work only on POSIX hosts, which means Linux or macOS. One recommendation applies to either machine: use a case-sensitive filesystem, so check what your laptop and your servers are formatted with.

The operating system isn't the only condition. The stores are downloaded and synced by `EnvironmentWorker` from the Python, TypeScript or Go SDK, while the `ant` CLI worker and the C#, Java, PHP, Ruby and Rust SDKs don't mount them. This feature isn't available on Claude Platform on AWS or on Claude Models on Google Cloud (Anthropic managed).